**Claude Code settings for work outside the main conversation**

Background sessions, agent teams, workflows and subagents each have their own keys in Claude Code settings. "Any file" below means user (`~/.claude/settings.json`), project (`.claude/settings.json`), local (`.claude/settings.local.json`) or managed settings deployed by an organization.

| Need | Key | Scope |
| :- | :- | :- |
| Background sessions edit the working copy with no git worktree | `worktree.bgIsolation` | Any file |
| Pick where Desktop SSH sessions put worktrees on a remote machine | `worktree.location` | User only |
| Choose how agent team teammates display | `teammateMode` | Any file |
| Set the agent count Claude aims for in dynamic workflows | `workflowSizeGuideline` | Any file |
| Have Claude plan a workflow for each substantive task unasked | `ultracode` | Any file |
| Control whether the word `ultracode` in a prompt starts a workflow | `workflowKeywordTriggerEnabled` | Any file |
| Choose the prompt cache lifetime for subagents | `subagentPromptCacheTtl` | Any file |

Several rows carry details that are easy to miss. `subagentPromptCacheTtl` reaches beyond subagents, covering other requests made outside the main conversation as well. `workflowSizeGuideline` is a target that Claude aims for. With `workflowKeywordTriggerEnabled` set to `false`, a person can type `ultracode` without starting a workflow.

`teammateMode` concerns display, not models. An older global config key for teammate models, `teammateDefaultModel`, was removed in Claude Code v2.1.234. Global config refers to `~/.claude.json`, a different file from the settings files.

A related key from the same "Model and responses" group as the cache setting is `switchModelsOnFlag`. It decides between switching models automatically and pausing when a safety classifier flags a request, and any settings file can hold it.